**Q: The customer sent both a STEP file and a drawing. I assume that makes it path C1 in the claude-for-manufacturing geometry estimate?**

It does not. A C1 line that also has a drawing is C2, the path where the model is generated from the drawing. Path `C1` covers a STEP or other 3D file with no drawing at all. In that case the file is imported and read, nothing is generated, and `origin` is `customer_step` or `hand_entered`.

The contract attaches a warning to C1. STEP import through the connector is unverified, and so is reading the STEP as text without CAD.